Before resending declined conversations to a different model, a legal-history study assistant runs a helper that strips every trace of earlier model reasoning from the transcript. All other request fields are copied over untouched. The developer wonders whether the effort is in the right place.

It isn't. When a request refused in a Claude Message Batch (a result of type `succeeded` with stop reason `refusal`) is retried on another model, thinking blocks can stay in the conversation history, so the stripping helper isn't needed. The request's settings are the part that needs attention: they must fit the second model. If the retry goes to `claude-opus-4-8`, for example, the fields in `params` should be checked against that model before the request is sent.

Batch results omit the original request, so the assistant rebuilds each conversation from its own records, matched by `custom_id`.